While a Claude Managed Agents session is paused because it reached its budget, an attempt to interrupt it produces no trace on the event stream. The event is accepted, but it has no effect and is never echoed, neither as queued nor as processed. A client waiting to see that `user.interrupt` event come back on the stream would keep waiting.